A PuTTY `.ppk` key with no passphrase gets an unencrypted copy when Claude Desktop 18.35363.0 or later on Windows converts it to OpenSSH format for `ssh`, while a key that has a passphrase gets a copy encrypted with it. Either way, nobody but the user, SYSTEM, and Administrators can open the copy, and the app retains it while a saved SSH connection names the `.ppk` file. Its location is `ssh\ppk-keys` in the app's application-data directory.